**Guessing at limits before a ticket rush**

Before each holiday season, an online toy shop's support bot team estimates headroom from a hand-built usage chart. The bot runs on Amazon Bedrock. The team would also like to test new Claude models on launch day and take questions straight to Anthropic.

Claude Platform on AWS offers all three. The Claude Console shows quotas and usage analytics, and users sign in to it through the AWS Console. Support comes directly from Anthropic; the `request-id` response header is the ID to quote when contacting them. New models and features typically arrive the same day as on the Claude API, whereas Bedrock follows its own release schedule.

Same-day access is typical rather than promised, and it is subject to the platform's feature limitations, which the team should review before planning around a launch.